**Getting a stalled thread moving again**

Mateo, an event planner, has a long Slack thread about a conference schedule. Claude showed a working indicator under his last request and never replied, though it answers elsewhere. The thread has no mute notice and no notice that someone stopped the response.

Claude Tag, the Claude app in Slack, has a command for a stuck session that someone in the thread sends:

```
@Claude !restart
```

It archives the stuck session and starts a fresh one that rereads the thread, so a follow-up message in the same thread gets an answer. Starting a new thread and restating the request also works.

Treat `!restart` as a last resort. It abandons whatever the session was midway through, with no way to resume it, and a silent session may still be working through a long task.